Diego handles contracts for a construction company and is about to sign with a subcontractor he has never used. He would like to see what is on the public record about the firm, whether there are any government-related signals, and whether anything unusual has happened to it. He looks for matching tools in Dun & Bradstreet's plugin for Claude.

Three of the 24 tools in D&B Risk Analytics, Dun & Bradstreet's plugin in the Claude marketplace, carry names for those topics: RAPublicFilingsTool, RAGovernmentIndicatorsTool and RASpecialEventsTool. Read in order, the names refer to public filings, government indicators and special events. Like every tool in the plugin, they start with "RA" and end with "Tool". The marketplace listing names these three tools without spelling out which filings, indicators or events each one covers.